**When teammate panes fail to appear in iTerm2**

If you spawn teammates in an experimental Claude Code agent team and their panes never show up in your iTerm2 window, switch to iTerm2's own panes. Be aware that afterward teammates won't start unless Claude Code is running in iTerm2 and the `it2` command-line tool is set up. The change is made by giving the `teammateMode` setting the value `"iterm2"` and restarting:

```json
{
  "teammateMode": "iterm2"
}
```